**Save these values before archiving an agent's credential**

Three values vanish when a workload authorization grant credential is archived in Claude Managed Agents: `issuer`, `aud_tenant` and `scope`. Copy down the current settings beforehand, then archive or delete the old credential and create its successor. This sequence is the way to fix, say, a mistyped account identifier, since nothing inside `auth` is editable on a `wag` credential. A rename through `display_name` or an edit to `metadata` needs only an ordinary update. The feature is in beta.